Finance at a meal-kit company asks what each menu suggestion from its Claude-powered planner costs. The developer built the eval with `/claude-api build-eval`, skipped cost when choosing which extra measurements to show, and now fears the information was never captured.

Skipping it is reversible. The chosen side-channel metrics (per-case measurements besides output quality, such as latency or output length) are stored as `perf_fields` in `_state.json`, and that choice is only about what to display as columns in the report's full viewer and in hillclimb's status table. The runner records `model` and `usage` regardless of the selection. Because those two were kept, `cost_usd` can be added later. The developer adds `cost_usd` to the displayed metrics and gets a cost column to answer the finance team's question.